A user whose websites are spread over more than one organization may want to see those sites, line up a batch of edits and choose when the results go to production. Viewing sites across multiple connected organizations, queuing several changes at once and deploying to production when ready are all supported by Flint, the AI website builder plugin found in the Claude plugin marketplace.